**Twenty-four tools with one prefix**

Twenty-four tools, each named with `signeasy_` at the front, make up the tool list of one contract-tracking plugin in the Claude marketplace. Listed alphabetically, they run from `signeasy_aggregate_contracts` to `signeasy_query_contracts`. Between them they address signature requests, contracts, documents, templates, workspaces and account information. The shared prefix matches the name of the plugin they belong to, Signeasy.